**Single-shot `query()` and error results (Claude Agent SDK)**

A single-shot `query()` first yields an error result and then raises an exception in Python or throws in TypeScript. Put the message loop inside try/except or try/catch. Since the exception comes after the messages, the loop has already stored any session ID and agent ID it saw. In this Python example, `options` holds the query's `ClaudeAgentOptions`.

```python
try:
    async for message in query(
        prompt="Use the endpoint-finder agent to find all API endpoints in this codebase",
        options=options,
    ):
        if hasattr(message, "session_id"):
            session_id = message.session_id
except Exception as error:
    print(f"Session ended with an error: {error}")
```